**Could someone show me a curl command that enables the Compliance API? I've got my key in an environment variable.**

On the Claude API, post a `state` of `enabled` to the Update Compliance Settings endpoint, `/v1/organizations/compliance_settings`. This command reads the key from `ANTHROPIC_API_KEY` and sends it as a bearer token:

```bash
curl https://api.anthropic.com/v1/organizations/compliance_settings \
    -H 'Content-Type: application/json' \
    -H 'anthropic-version: 2026-10-21' \
    -H "Authorization: Bearer $ANTHROPIC_API_KEY" \
    -d '{
          "state": {
            "type": "enabled"
          }
        }'
```

The `anthropic-version` header, set here to `2026-10-21`, is optional for this endpoint. Enabling the Compliance API this way also begins the capture of organization activity events, and a 200 response returns the updated settings.